**When the review must follow house rules**

Sofia sells commercial cleaning contracts. Her company has its own written rules for when a deal may leave each stage, and her manager wants every weekly write-up laid out like the last one. She has been reformatting drafts by hand and second-guessing how deals were judged.

Claude Cowork handles both when the reference docs sit in the working folder, the folder it reads from and writes to. With the stage exit criteria there, Cowork scores hygiene against the team's own definitions. With last week's review doc there, the new doc follows the format the manager already expects.

Sofia drops `stage-exit-criteria.pdf` and `review-doc-W16.docx` beside this week's pipeline export, points Cowork at the folder, and runs her pipeline review prompt.